Priya works at a consulting firm in Anthropic's partner program and has two old training logins, one on anthropic.skilljar.com and one on anthropic-partners.skilljar.com. She opens Claude Academy, Anthropic's learning site, expecting both histories to be waiting in one place.

Neither account moves to Claude Academy automatically, and the two can't be combined. For the anthropic.skilljar.com account, Priya has to act before that site closes in early December. She signs in to Claude Academy with a Claude account whose email matches her anthropic.skilljar.com email, then imports her history with the "Import your Skilljar progress" banner on the Your learning page or the same option in Settings. The import only works when those emails match.

Her anthropic-partners.skilljar.com account needs no rescue, because the closure doesn't touch it. She keeps using that site for partner training.